**Decision guide: does your Claude Cowork artifact need republishing?**

Claude Cowork artifacts fall into two kinds. Live artifacts, made before August 19, 2026, can't be edited in place, while later ones can be handled normally. These questions sort out which case applies.

**When was the artifact made?**
If it was made in Cowork on or after August 19, 2026, it works like any other Claude artifact and is not a live artifact. If it was made earlier, it is a live artifact.

**Does your organization use customer-managed encryption keys (CMEK), zero data retention (ZDR), or a HIPAA-ready configuration?**
An organization with any one of these three keeps using live artifacts in Cowork.

**Do you want to change a live artifact, or only use it?**
Opening and sharing it require nothing extra. Changing it means republishing: open the live artifact, click "Share," and choose to republish it as a new artifact. The republished copy is then editable like any other artifact.

**Which plan are you on?**
The plan affects which interface you may see. The new Claude experience, which merges chat and Cowork, is rolling out to Pro, Max, and Ultra plans. On Team and Enterprise plans it is available where **Chat and Cowork unified** is turned on. In the new experience, the republishing steps may look somewhat different.